**The `restricted` Pod Security Standard for the runners' namespace**

The `restricted` Pod Security Standard is enforced on the Kubernetes namespace of Claude Code self-hosted runners behind the self-hosted Agent Proxy (public beta), because an account that can create Jobs can start any pod there. Give the runner's pod template its non-root settings first, then run this from a shell with cluster access:

```bash
kubectl label --overwrite namespace claude-runners pod-security.kubernetes.io/enforce=restricted
```

If the proxy shares the cluster, also have an admission policy refuse pods in the runners' namespace that target the proxy's nodes. Otherwise, run the proxy on a VM or in another cluster.